Years of bookmarks include a few MCP community channels that Lukas, a freelance integrator, used to read: one on balancing load, one on how agents talk to each other, one on security. He wants to learn what was planned for each.

The suggested migration path in SEP-1302 (created 2025-08-05, Final), which formalized Working Groups and Interest Groups in Model Context Protocol governance, covered them. It proposed retiring four Community Working Groups: agent-comms, load-balancing, tool-interfaces and schema-validation. Two others, server-identity and security, were to merge with their Steering equivalents. On the Steering side, the same plan made Server Identity a Working Group and Security an Interest Group. Lukas's load and agent channels were therefore slated for retirement, while security discussion was directed to the merged group. The SEP is a historical record and does not reflect what changed after finalization.